**Where in a Claude Messages API request is PHI allowed when tools are strict?**

In message content only, meaning the prompts you send and the responses that come back. With strict tool use (`strict: true` on a tool definition), protected health information (PHI) in message content is protected under HIPAA safeguards. The tool's `input_schema` is handled differently: the Claude API compiles it and caches the result separately, for up to 24 hours since last use, and that cached copy does not receive the same PHI protections. The feature is HIPAA eligible provided the schema stays free of PHI, which covers its property names, `enum` values, `const` values and `pattern` regular expressions.